**How do I read Claude projects through the Compliance API?**

*I can pull chats already. Now I've been asked about "projects" in our Claude Enterprise org. What are they, which endpoints cover them, and does the new projects experience need a different API?*

A project groups related chats together with custom instructions, knowledge base content, and attached files or text documents. These Compliance API endpoints expose them:

- List projects
- Get project details
- List project attachments
- Get project document content

Use a Compliance Access Key with the `read:compliance_user_data` scope. The endpoints are limited to Claude Enterprise organizations.

You don't need a separate API for the new projects experience, where Claude runs the work in remote sessions. Those projects come back from the same endpoints, with some differences, such as attachments being ordered by file path.